While prototyping a Ruby chatbot for a local library, a volunteer pasted her secret key straight into the script. Now she is about to push the repository for other volunteers and realizes the key would travel with it.

The Ruby tutorial for building a Model Context Protocol (MCP) client keeps the key out of the code. The Anthropic API key comes from the Claude Console and is stored in a `.env` file in the project directory:

```bash
echo "ANTHROPIC_API_KEY=your-api-key-goes-here" > .env
```

`ANTHROPIC_API_KEY` must be kept secure, so the file is then listed in `.gitignore`:

```bash
echo ".env" >> .gitignore
```

The volunteer removes the pasted key from `client.rb`, replaces the placeholder in `.env` with her real key, and runs the second command before committing. The project includes the `dotenv` gem, which `client.rb` pulls in with `require "dotenv/load"`.